**Code on GitHub, agent in Claude Managed Agents: what connects them?**

Fixing a bug in a GitHub project requires the agent's session to have that project's code. Claude Managed Agents (beta) delivers it by mounting the repository at session creation. A Java developer lists the repository among the settings of the new session, next to the ID of an agent that already exists and the ID of an environment. The mounted repository is called a session resource. It is declared in `SessionCreateParams` and takes effect through `client.beta().sessions().create(...)`.

```java
SessionCreateParams.builder()
    .agent(agent.id())
    .environmentId(environment.id())
    .addResource(BetaManagedAgentsGitHubRepositoryResourceParams.builder()
        .url("https://github.com/org/repo")
        .mountPath("/workspace/repo")
        .authorizationToken("ghp_your_github_token")
        .build())
```